**Why a saved session can continue in a different AWS account**

A Claude Code session begun under one AWS account, perhaps one with its own retention rules, can be picked up from an SSH host and carried on under a second account. Claude Desktop doesn't block this, because the test it applies doesn't distinguish between AWS accounts or between regions, and is no more trustworthy than the session file it reads. That test is the Amazon Bedrock check for `/resume`, which serves Linux or macOS hosts in Claude Desktop 6.28899.6 or later.